Writing the tool loop by hand, with direct calls to the Messages API, is required for any agent that uses async tools, where a slow call is answered with `status: "running"` and finished later. Such a loop must send running results and answer Claude's calls to `wait`. The SDK's ready-made alternative does neither: its tool functions have no way to leave a call running, and it replies to `wait` with its unknown-tool error, for example `Error: Tool 'wait' not found`. That alternative is the Anthropic SDK's tool runner.